**Letting Claude add an item to a list in an MCP App, using zod**

To have Claude append entries to a shopping list shown in an MCP App, the view's bundled TypeScript script creates an `App`, describes the input in zod (4.2 or later), supplies a function that updates the DOM and returns a text result, and connects last. The registration call that joins these parts into an app tool is `app.registerTool`, found in `@modelcontextprotocol/ext-apps` 1.7.0 or later.

```ts
import { App } from "@modelcontextprotocol/ext-apps";
import { z } from "zod";

const app = new App({ name: "Shopping list", version: "1.0.0" });

app.registerTool(
  "add_item",
  {
    title: "Add item",
    description: "Add an item to the shopping list that is open in this view.",
    inputSchema: z.object({ name: z.string().describe("The item to add") })
  },
  async ({ name }) => {
    /* update the DOM */
    return { content: [{ type: "text", text: "Added " + name + "." }] };
  }
);

await app.connect();
```